Subtitles for an entire film back catalog: that was the single request sent to an agent at a video captioning service. The developer wonders what keeps the model bill for such a job in check.

On self-hosted Claude Managed Agents, the agent may use dynamic workflows (beta), writing a script that starts many agents in a background workflow run. By default one run can start 1,000 agents and continue for about a day. The cost control is a session budget, which the client should set on every session whose agent has workflows. Its amount is in cents, so "500" means $5.

A budget is not an exact ceiling. When the session reaches it, each agent that is running still completes the model request it has in progress. With many agents active, a run can end up spending several times a small budget, and the developer should plan for that overrun.